**`default_installation_preference`**

`default_installation_preference` is a field on plugin marketplaces returned by the Claude API's `GET /v1/organizations/plugin_marketplaces` endpoint for Claude Enterprise organizations. On an organization marketplace, it holds the organization-wide setting applied to each Plugin in that marketplace that has no setting of its own. The named values are `required`, `auto_install`, `available` and `not_available`. On a member's personal plugin marketplace, the field is null.

```json
"default_installation_preference": "auto_install"
```